`commerce-merchant-operations` is a skill in commerce-builder, the Claude Code plugin in the GitHub repository anthropics/commerce-agents. It describes the repository's reference merchant agent: its flows, staged changes and host approval, metrics drawn from tool results, the analysis delegate, store memory, components and marketplace rules. Its description says to load it when building or reviewing an agent for the operators of a store, property, subscriber base or venue. The plugin that contains it installs with two commands:

```bash
claude plugin marketplace add anthropics/commerce-agents     # or the path of a local clone
claude plugin install commerce-builder@claude-commerce-agents
```